A conference-planning app crashes when it draws the checklist for a job that scores speaker proposals, because one step has no subtitle. The checklist comes from `workflow_run.created`, the first event of a workflow run (an execution of an agent-written program) in Claude Managed Agents (beta). The event has this shape:

```json
{
  "type": "workflow_run.created",
  "id": "sevt_01abc...",
  "workflow_run_id": "wrun_01J8XkN5uT3vHpLqRfWdY2",
  "name": "Score speaker proposals",
  "description": "Reads and ranks each proposal.",
  "phases": [
    { "id": "wrph_01Kd3a1f3", "name": "Read the proposals", "description": "Scores each one." },
    { "id": "wrph_01Kd3b7c9", "name": "Rank the results", "description": null }
  ],
  "processed_at": "2026-10-09T14:01:45Z"
}
```

The `id` identifies the event, and `workflow_run_id` identifies the run. Each entry in `phases`, the stages the workflow declares, has an `id`, a `name`, and a `description` that is `null` when the workflow gives none. The developer makes the subtitle optional and also handles an empty `phases` list.